The Claude button opens the Claude for Outlook pane, and its location differs from one Outlook client to another. If the button is missing after installation, open or select a message first, and then look in the place where that client puts it. In desktop Outlook the add-in may not appear right away, so restart Outlook when the button is still not there.